**`/status` and the session kind**

`/status` in Claude Code was changed in version 2.1.221, released August 4, 2026, to show the session kind. A session is reported either as `interactive` or as a background job. A background job carries one of two further labels, `attached` or `unattended`, so three values can appear in all.